**When does it pay to store a cursor for Anthropic's Compliance API Activity Feed? We have a database available.**

Choose cursor-driven incremental reads, in which you persist a cursor from one response and pass it on the next request, when these conditions hold:

- You want the lowest latency between an activity occurring and your pipeline ingesting it.
- You want to avoid re-reading pages that you have already drained.
- You have a durable place to persist the cursor between runs.

Your database covers the third point, so the decision rests on the first two. If neither matters much, and your job runs on a fixed schedule with stateless workers that tolerate overlap, window polling with `created_at.gte` and `created_at.lt` returns identical `Activity` objects.